Configuration gating is one of four reachability axes in the Default Attack Surface Reduction stage of Anthropic's Claude Security plugin. It runs from reachable in the default configuration, to reachable only behind an explicit opt-in, to compiled out. Code that is not explicitly enabled must not be reachable, and the enablement check must run before any parsing of attacker input. Code that the shipped default turns on but default functionality does not use should move behind an explicit opt-in. When the component has no configuration option to gate it, adding one that defaults to off is part of the fix.